A penetration tester probing a Model Context Protocol (MCP) client types an argument that looks already encoded: `=?base64?literal?=`. It is ordinary ASCII, so the client copies it unchanged into the header, where nothing distinguishes it from a real encoded value.

SEP-2243 (created 2026-02-04, Final) closes this ambiguity for the Streamable HTTP transport. Clients mirror parameters marked `x-mcp-header` into `Mcp-Param-{Name}` headers, and they flag Base64 content with a sentinel pattern: the prefix `=?base64?` and the suffix `?=`. Any plain-ASCII value that itself starts with `=?base64?` and ends with `?=` MUST also be Base64-encoded. The tester's input should therefore produce:

```http
Mcp-Param-Val: =?base64?PT9iYXNlNjQ/bGl0ZXJhbD89?=
```

Decoding that header gives back the literal text the tester typed. The finding is a missing sentinel check in the client. The SEP records the design as accepted, and the current MCP specification takes precedence over it.